`https://api.anthropic.com/v1/messages` is the endpoint of the Claude Messages API for raw HTTP requests. A call to it carries three headers: `Content-Type` set to `application/json`, `x-api-key` set to the API key, and `anthropic-version` set to `2026-10-21`. In a cURL command, with the key stored in the environment variable `ANTHROPIC_API_KEY`, they look like this:

```bash
curl https://api.anthropic.com/v1/messages \
  -H "Content-Type: application/json" \
  -H "x-api-key: $ANTHROPIC_API_KEY" \
  -H "anthropic-version: 2026-10-21" \
  -d '{"model":"claude-opus-5-6","max_tokens":16000,"messages":[{"role":"user","content":"Hello"}]}'
```